**Can I distinguish someone asking for a phone verification code from someone actually completing verification?**

Yes, because the Compliance API records them as separate activity types in `GET /v1/compliance/activities`. When a user requests a phone verification code, the feed shows `phone_code_sent`. When a user successfully verifies their phone code, it shows `phone_code_verified`. Seeing the first type alone tells you only that a code was requested; the second is the one that confirms success. Each activity has an `actor` plus optional `id`, `created_at`, `organization_id` and `organization_uuid`. A request for both types looks like this:

```
GET /v1/compliance/activities?activity_types[]=phone_code_sent&activity_types[]=phone_code_verified
```